**Is there a soft delete or restore for Claude Platform user profiles? And what's the Python call?**

You can't undo a user profile delete, so treat it as final. In the Anthropic Python SDK, pass the profile's `uprof_` ID, using credentials for the organization that created it:

```python
client = anthropic.Anthropic()

deleted = client.user_profiles.delete(profile_id)

print(deleted.id)
```

This sends `DELETE /v1/user_profiles/{id}`. A successful response echoes the ID, available as `deleted.id`, along with `"type": "user_profile_deleted"`. Stop sending that ID on inference requests. If the profile is attached to a workspace, the API refuses the delete with a `400` until you archive that workspace.